**Q: What's in the background check that ip-legal shows me before it writes a cease-and-desist letter?**

The `/ip-legal:cease-desist` skill in Anthropic's claude-for-legal repository presents counterparty diligence as one short in-chat memo, headed `## Counterparty diligence — [Entity Name]`, for your sign-off before the draft. It covers seven items: legal entity, size and resources, IP portfolio, litigation history, counsel, DJ-plaintiff risk (the likelihood that the recipient files a declaratory-judgment action) and relationship risk. After those, the memo lists the automatic escalations from your practice profile that the diligence triggers. It closes with confirmation questions: whether you want to proceed given the diligence, and whether any automatic escalation applies.